Data with spliced and unspliced layers is set up in scvi-tools 1.x by `scvi.external.VELOVI.setup_anndata(adata, spliced_layer="spliced", unspliced_layer="unspliced")`, the method of the veloVI model, which lives in the `scvi.external` module. Data with RNA and ATAC layers held in a MuData object, `mdata`, goes through `scvi.model.MULTIVI.setup_mudata(mdata, rna_layer="counts", atac_layer="counts")`, which belongs to MultiVI. Both calls are given in `environment_setup.md`, the scvi-tools environment reference of Anthropic's Bio-Research plugin.